The Clarity AI plugin for Claude accepts three ways of looking up an investment fund: by name, by ISIN or by CUSIP. For a fund found through one of these searches, the plugin returns a simulated Article classification under SFDR 2.0, the framework proposed by the European Commission. These classifications show how a fund may be classified under the proposal.